Anthropic's `pptx` skill, found in the anthropics/skills GitHub repository, sets color defaults for PowerPoint decks that Claude builds. If no background is specified, Claude should use white (`FFFFFF`) or the user's brand palette. It should not fall back on cream or beige, and the skill names `F5F5DC`, `FAF0E6`, `FAEBD7` and `FFF8E1` as warm-neutral defaults to avoid. Blue is not to be the default either: colors should reflect the specific topic of the deck.